When creating a dream with Anthropic's Ruby SDK, a developer can decide whether the input memory store gets updated in place or whether a new memory store is created instead. Support for dreaming arrived on 2026-07-16 in version 1.56.0, and this choice followed about a month later. It came on 2026-08-13 in version 1.62.0, under the name `output_behavior`.